# Design Note: Storing Thinking Blocks in a Multi-Turn Claude API Application

**Context.** A chat application adopts extended thinking, the Claude API feature in which Claude reasons in a thinking block before giving its answer. The team wants its benefits: stronger reasoning on complex tasks, higher accuracy on difficult problems and a view into Claude's thought process. It accepts the trade-offs, which are paying for thinking tokens, waiting longer for responses and writing more complex response handling. This note covers the response handling.

**Decision 1: thinking text is never edited.** A thinking block includes a signature, a cryptographic token that ensures the text has not been modified. The signature exists to prevent developers from tampering with Claude's reasoning, because tampering could potentially steer the model in unsafe directions. The application therefore stores thinking text exactly as it was received.

**Decision 2: assistant messages are stored whole.** Some responses contain a redacted thinking block, returned in place of readable reasoning when internal safety systems flag the thinking. Such a block looks unusable to the application, but it contains the real thinking in encrypted form. Passing the complete message back to Claude in later conversations preserves the context, so the history layer keeps redacted blocks.

**Decision 3: the redacted path gets its own test.** A developer can force a redacted thinking block, for testing purposes, by sending Claude a special trigger string. The test suite includes one such request and passes only if the application processes the response gracefully and does not crash.